The dome projector at a planetarium is driven by a program on a PC in the control booth. A developer wants a Claude agent to cue shows through it and wonders who actually makes the call.

Claude Managed Agents covers this with custom tools, which your application executes, not Anthropic. The exchange has three steps:

1. The session emits an `agent.custom_tool_use` event carrying the tool's inputs, such as the show to cue.
2. The booth program reads the event's `evaluated_permission`. On `allow` it runs the call. On `ask` it sends a `user.tool_confirmation` and runs the call only after approving. It then returns a `user.custom_tool_result`. A denied call is neither run nor answered with a result.
3. The session continues once every blocking call is resolved.

With async tools, the session can stay `running` while calls are still open.